A furniture maker's quoting agent hears from a customer that the dining table has to fit through a 70-centimeter doorway. It passes the design job to a helper with the words "draft the table we discussed," and the helper comes back with a one-piece top far too wide for the door.

The helper never saw the discussion. In a Claude Managed Agents (beta) multiagent session, each agent runs in its own thread, a context-isolated event stream. Threads have the filesystem in common, while conversation history and tools stay separate, so the helper also cannot count on tools configured for the lead agent.

Facts reach a subagent by two routes. The coordinator, the agent that delegates, can state the doorway limit in the delegated message, or it can write the requirements to a file on disk. The quoting agent's system prompt can tell it to spell out every customer constraint when it delegates.